**I figured memory versions would be nested under `/memories/{memory_id}/` in the REST API. Where do they really live?**

They hang off the store. For Claude Managed Agents memory stores, versions (the immutable `memver_...` snapshots recorded on each mutation) are listed and redacted at these routes, while an individual memory has its own path:

```
GET    /v1/memory_stores/{memory_store_id}/memory_versions
POST   /v1/memory_stores/{memory_store_id}/memory_versions/{version_id}/redact
POST   /v1/memory_stores/{memory_store_id}/memories/{memory_id}
```

The `GET` lists versions, and you narrow it to one memory with the `memory_id` filter. The `redact` route scrubs content from the historical version named by `{version_id}`. The last route addresses a single memory by its `mem_...` ID. These requests use the public beta header `agent-memory-2026-07-22`; combining it with `managed-agents-2026-04-01` on a memory store request returns a 400.